When a Zoom chatbot is missing from Team Chat, one setting to check is the one that the Zoom plugin's team-chat setup guide (Anthropic's knowledge-work-plugins repository) describes as a condition for the bot appearing at all. It takes a webhook endpoint, entered as the Bot Endpoint URL, and a command such as `/mybot` for invoking the bot, entered as the Slash Command. The setting that must be enabled is Team Chat Subscription.